A gap of $0.20 USD per session (95% confidence interval $0.11 USD to $0.29 USD) separated two ways of scheduling identical edits in a long triage agent that Anthropic ran on Claude Sonnet 5. Both schedules used the 5-minute prompt cache, switched effort from low to the default, and added one tool, edits that each invalidate cached tokens. Applying them in the middle of the session was the more expensive schedule. The cheaper one grouped them at the compaction boundary, meaning the first request sent after the context was first summarized.